**Q: I'm new to this. I want Claude to turn plain-English questions into database queries. What do I need to put in the prompt?**

The task is called Text to SQL, and the Claude Cookbook guide "Text to SQL with Claude" (published September 23, 2024) lists three ingredients for a good prompt. First, give clear instructions for what the model should do. Second, include the user's natural language query, such as "What are the names of all employees in the Engineering department?" Third, include the database's schema, meaning its tables, columns and column types. The schema is there so that Claude knows how to translate the question into SQL for your particular database. The guide's basic prompt, sent through the Claude API from Python to `claude-sonnet-5-5`, contains exactly these three parts.